**We run an agent on the Claude API that can go through a lot of tool calls, and the requests just keep getting bigger. Is this what message threads are for?**

That is the intended case. Message threads (beta, Messages API) let the server hold the conversation briefly so that you send only the new messages. They fit long multi-turn loops such as an agent's tool loop or a long chat.

Without a thread, every turn uploads the entire conversation, and the API validates and tokenizes all of it again. With one, your requests stay small, and time to first token (the wait before the response starts) stays lower and steadier as the conversation grows. In a tool loop, a follow-up request typically holds just the `tool_result` blocks that answer the previous `tool_use`.